On the Agent SDK runtimes of anthropics/commerce-agents, component payloads come back as a group in `result.ui` once the turn is over, although the executor is the same one. In the event stream, each component's `ui` event has a `stream_id` equal to its call id, and a `tool_result` comes after it with a `status` of `ok`, `error`, or `blocked`. The stamping and ordering are done by `outcome_events` in `commerce_common/turn.py`.